**We run self-hosted Claude Managed Agents on both Compose and Kubernetes. How does the Microsoft Foundry key get delivered in each?**

The variable is the same in both places: `ANTHROPIC_FOUNDRY_API_KEY`. The server reads it from its environment when `inference.provider` is `foundry`. Only the delivery differs.

In the Compose stack, pass the variable to the server. If doing so changes `.env` or `docker-compose.yml`, run `docker compose up -d`, because restarting doesn't reread those files.

On Kubernetes, add the variable to the Secret named `cma-server-upstream`. Check your server values file first: with `earlierNames: true`, that Secret goes by another name, which you look up in the list of earlier object and command names.

Don't use `ANTHROPIC_API_KEY` for this key, since the server ignores it under `foundry`.